A support agent with eight years on the phones hears that AI is coming to her team and asks her manager what it changed, day to day, for people in her job elsewhere.

Her manager could point to the Claude customer case study on Humach, a customer experience solutions provider using Claude in Amazon Bedrock. The case study, which names no specific Claude version, says Claude helps Humach's human agents resolve customer issues faster and more accurately. It does so by quickly summarizing relevant information and providing context-aware suggestions. The case study adds that this reduces repetitive tasks and lets agents focus on complex, high-value interactions, improving job satisfaction as well as customer satisfaction. Humach's clients are affected too: the platform provides self-service knowledge that lets users find answers without having to speak to a live agent.